**Finding a slow hook**

Working out which hook is slowing a session starts in the debug log, written with `claude --debug` or `claude --debug-file <path>`. From Claude Code v2.1.296, a command hook's run time is logged on completion for tool events, `UserPromptSubmit`, `SessionStart`, `Stop` and several others, though not for every event. In the sample, `PostToolUse` is the event, `Write` the matched tool, the bracketed path the command, status 0 the outcome and 31ms the duration; a plugin name appears too when the hook came from one. Search for `Hooks:` lines ending in a duration.

```text
Hooks: PostToolUse:Write [.claude/hooks/log-write.sh] finished with status 0 (31ms)
```